A developer-tools lead whose engineers already had coding assistants wanted to know if any firm in the same position had seen a newer tool change usage much. Optiver, the trading firm, is one such case. Its engineers had used AI coding tools for 2 years before what Anthropic's case study on Optiver calls a step change in late 2025. Pat Cooney, Head of Platform Engineering at Optiver, tied the change to Claude Code: "Claude Code was an adoption moment that we hadn't seen before, even with the existing coding agents that we had." Cooney's comparison was therefore made against coding agents that Optiver already had in place, at a firm with prior experience of such tools.